`default`, written literally as the workspace value in Workload Identity Federation (WIF) on Claude Platform, stands for the organization's Default Workspace. Both the `workspace_id` field of `POST /v1/oauth/token` and the `ANTHROPIC_WORKSPACE_ID` variable accept it. The form is deprecated, so the Default Workspace should be identified by its own `wrkspc_...` tagged ID instead.

```bash
# Deprecated
export ANTHROPIC_WORKSPACE_ID="default"

# Use this form
export ANTHROPIC_WORKSPACE_ID="wrkspc_..."
```